**Q: I thought plugin skills were fixed. Our reviewers all score contracts a bit differently, and the stock /review doesn't know our fallbacks.**

A plugin skill such as `/review`, from the Commercial Legal plugin, is a starting point. You can customize it with your team's own practices, or save the work you've done as a new skill. After a review in Claude Cowork, say:

```
Make what we've done in this task so far into a skill, or edit the /review skill with my feedback.
```

Once your customized `/review` carries your playbook, red-flag list and fallback positions, share it with your teammates. Every reviewer then scores contracts the same way, and the business sees a consistent first pass whoever picks it up.